The Teams write tools in Claude's Microsoft 365 connector number four. `teams_send_chat_message` sends a message in an existing Teams chat and requires `ChatMessage.Send`. `teams_send_channel_message` posts or replies in a Teams channel, and `teams_reply_channel_message` replies in a channel thread; both require `ChannelMessage.Send`. `teams_create_chat` starts a new Teams chat and requires `Chat.Create`. These permissions apply to work or school accounts, and the tools are exposed when the organization enables write tools.